**Running only train cases first is a mistake**

It may seem economical to score just the train cases before editing a Claude-powered app, but the starting measurement for hill-climbing has to include every case in the eval. The app stays unmodified for this run, and prompts are repeated as many times as the agreed rep count says. Written to both `_state.json` and `baseline/`, this full-set run is the baseline.